At a landscape design firm, one designer has explained the preferred plant suppliers to her AI assistant. A colleague has explained the drainage rules of thumb to his. Neither assistant knows what the other was taught, so a new hire has to explain both topics again.

The firm is missing shared memory, one of the three key capabilities of a multiplayer agent in the Claude Academy course Building Effective Human-Agent Teams. A multiplayer agent operates as itself rather than as an extension of one user, and over time its memory grows from every person who works with it.

With such an agent, both designers would work with the same agent. Her supplier preferences and his drainage guidance would each feed one memory, which keeps growing as the new hire and others work with it too.